**Q: What does Shopify's CTO see as the main benefit of Claude?**

Mikhail Parakhin argued on Office Hours with Boris Cherny that the real payoff of working with Claude is doing what wasn't possible before. His own example was a long-standing problem he finally cracked: "I came up with a solution to a problem that for seven years I've been trying to solve … I cannot solve it without the model, but the model cannot solve it without me either." In the Shopify CTO's telling, the result depended on both parties, since neither he nor the model could reach it alone.